New primitives that come out of Model Context Protocol (MCP) work on tasks and server-initiated notifications are expected to be covered by conformance tests. A specification and reference implementations in Tier-1 SDKs do not meet every goal on their own, because test coverage is listed separately. Conformance test coverage for the new primitives is its own success criterion of the MCP Tasks and Events Working Group.